**How does a revocation request identify a Claude sign-in? Do I need some ID from the token response?**

You identify it with the token itself, sent in the `token` parameter. Signing in with Claude, currently a Beta Service, creates no user profile, and its token response contains no `connection_id`, so neither is available to point at.

If your app is a public client, meaning one that sends no client assertion, the request carries exactly two parameters: `client_id` and `token`. Don't add `connection_id` or `user_profile_id` from a public client, because the revocation endpoint answers that with `unauthorized_client`. When the sign-in included `offline_access` and you want to end the whole sign-in connection, put the newest refresh token, or the access token issued with it, in `token`.